Hana had written three pages arguing for a new capability in the Model Context Protocol (MCP), complete with background and reasons. She worried that in a fast-moving chat it would scroll away before anyone read it, and she wanted to gauge whether others agreed.

GitHub Discussions is the channel for this. SEP-994, the MCP communication guidelines proposal created on 2025-07-17, assigns structured, long-form discussion to the project's GitHub Discussions and lists what goes there: roadmap planning for the project, announcements and release communications, community polls and consensus-building, and feature requests that come with context and rationale. Hana's write-up matches the last item, and testing agreement falls under polls and consensus-building. She can also watch the same place for announcements and release news.